Nine features in a farm-management dashboard call Claude, from spray-log summaries to livestock notes, and all of them share one Python SDK client. The maintainer wants every feature to try a backup model after a refusal without editing nine functions.

Client-side fallback, currently in beta, works at the level of the client. It is SDK middleware, meaning code that runs around each request, so it is configured once where the client is built:

```python
from anthropic import Anthropic, BetaRefusalFallbackMiddleware

client = Anthropic(
    middleware=[BetaRefusalFallbackMiddleware([{"model": "claude-opus-4-8"}])],
)
```

That single setting covers the requests the client sends, and the nine features hold no retry code of their own. The middleware handles the SDK's beta Messages methods, so each feature calls Claude through a method such as `client.beta.messages.create`. A tenth feature added later gets the same behavior by using this client.